Picture a slow export tool on a private Model Context Protocol (MCP) server, called from claude.ai through a Claude Enterprise MCP tunnel. The call gets interrupted partway, which can happen, and the tool is later called a second time. If the second run creates duplicates or corrupts the first run's work, the tool was not ready for that case. The best practice for tunnels is to make long-running tools safe to repeat.